Getting from a Zoom webhook to live streamed media involves two WebSocket connections rather than one. After the webhook comes the Signaling stage, then the Media stage, and streaming follows those. The Signaling WebSocket handles authentication, control and heartbeats, while the Media WebSocket carries the actual audio, video and transcript data. That is how the Zoom plugin's zoom-rtms skill, in the anthropics/knowledge-work-plugins repository, describes the two-phase design and lifecycle of Zoom Realtime Media Streams (RTMS).